**Is it true that Asana has an AI agent that writes campaign briefs and gets the process down to about fifteen minutes?**

Yes, by Asana's account. The agent is the Campaign Brief Writer, one of the Claude-powered Asana AI Teammates. A marketer starts by creating a request that states the objective and the target audience. The AI Teammate picks up that request, gathers relevant context and produces a structured brief for the team to review. The time figure comes from Arnab Bose, Chief Product Officer at Asana, who said in a Q&A with Anthropic: "What used to take days of back-and-forth becomes a fifteen-minute review cycle." The fifteen minutes describe the review cycle, so people still look over the draft.